**Why a Managed Agents session can't get a cap back**

A developer who might want a cost cap on a Claude Managed Agents session later has to create the session with a budget and keep that budget in place. For more headroom without losing the limit, replace the cap with a higher `max_list_cost` instead of removing it. Uncapped sessions stay uncapped, whether they began that way or had the cap removed. The rule behind this in the Managed Agents beta is that only a session with a current budget accepts a non-null `budget` value.